**My gateway's model allows fewer output tokens than Claude Code asks for. Wasn't the automatic retry for that removed?**

It was removed and then restored a day later. Claude Code 2.1.326 introduced an automatic retry at the limit named in a `max_tokens` error. Version 2.1.329 (November 19, 2026) removed that retry and advised anyone behind a gateway whose model takes fewer output tokens to set the `CLAUDE_CODE_MAX_OUTPUT_TOKENS` environment variable to that model's limit. Version 2.1.330 (November 20, 2026) reverted the removal, which brought back the automatic retry when `max_tokens` exceeds a model's or gateway's limit.

Run `claude --version` to see which release you have. If it reports 2.1.329, set `CLAUDE_CODE_MAX_OUTPUT_TOKENS` to the limit, or move to 2.1.330.